Marcus is about to hand in the Claude add-on he built for a chain of bike shops, and he worries that a mistake will surface only late in the process. The Claude directory submission portal addresses this with auto-validation. According to Anthropic's announcement of September 25, 2026, every submission is checked and safety-scanned as soon as the developer submits it. The purpose is to let developers catch issues early. Marcus submits his plugin, meaning his package of MCP connectors, Agent Skills, or both, and that act starts the check and the scan. It works the same way whether he points to a single remote MCP server or submits a GitHub repo that bundles servers and skills. The portal then shows him the safety scan results.